`client.messages.countTokens` takes one object with `model`, `messages` and `system`, the same names that describe a request in `client.messages.create`. In the Claude API TypeScript SDK the call is awaited, and the response object holds the token count in a field named `input_tokens`. The example counts a conversation and system prompt intended for `claude-opus-5-6`.

```typescript
const countResponse = await client.messages.countTokens({
  model: "claude-opus-5-6",
  messages: messages,
  system: system,
});

const tokens = countResponse.input_tokens;
```